Two guides written by an aquarium-supply shop's developer, one on reviewing code and one on shipping releases, were uploaded earlier as custom skills. He now wants them in the shop's GitHub repository and wonders how much rewriting that will take.

The format doesn't change. In Claude Managed Agents (beta), a skill is a directory with a `SKILL.md` file and any supporting files, and repository skills use the same `SKILL.md` format as uploaded custom skills. One repository can carry both guides as neighbors:

```
.claude/skills/code-review/SKILL.md
.claude/skills/release-process/SKILL.md
.claude/skills/release-process/scripts/run_checks.sh
```

With `.claude/skills` at the repository root, a cloud sandbox session that mounts the repository discovers both skills at startup. When a release task comes up, the agent reads that skill's `SKILL.md`, including the bundled `run_checks.sh`. The skills load unreviewed, so the repository must be one he trusts.